Wei wrote a greeting routine, packaged it in a folder named `my-plugin`, and loaded it into his TypeScript agent. He sends `/greet` as the prompt and the routine doesn't run.

The routine is a plugin skill, a capability bundled in a plugin. In the Claude Agent SDK, plugin skills are automatically namespaced with the plugin name to avoid conflicts, so a direct invocation takes the form `/plugin-name:skill-name`. When plugin skills don't work, using that namespace is the first check. Wei changes his prompt:

```typescript
import { query } from "@anthropic-ai/claude-agent-sdk";

for await (const message of query({
  prompt: "/my-plugin:greet",
  options: {
    plugins: [{ type: "local", path: "./my-plugin" }]
  }
})) {
  if (message.type === "assistant") {
    console.log(message.message.content);
  }
}
```

The same prompt format applies in the Python SDK. Claude can also invoke skills autonomously when they are relevant; the slash form is for calling one directly.